**Staging broke overnight with 400s from Amazon Bedrock and nobody touched the code. The lockfile did get regenerated. Related?** *We call `global.anthropic.claude-opus-4-6-v1` through an Anthropic SDK on `bedrock-runtime`.*

Very possibly. Regenerating the lockfile may have pulled in the latest Anthropic SDK, and that release sends API version `2026-10-21` by default, through Bedrock too. Claude models numbered 4.6 or lower on the `bedrock-runtime` endpoint don't support `2026-10-21` on Bedrock, so a request carrying it can come back as a 400 error.

Compare the installed SDK version with the one that last worked. Go back to that version, then pin it in the place where you install it, so that a future install can't move you up to the newer release again.